The Usage and Cost Analytics API can return different rows for a past month when a report by project or project tag is run again (Claude Platform beta, header `analytics-usage-cost-2026-08-24`). Start with two causes. Usage and cost may have changed later under the API's data freshness rules, or some usage from before December 15, 2026 (UTC) may have moved between projects. A move doesn't alter the organization's total, so a changed total means that the first cause applies.